Eve Legal, an AI-native platform for plaintiff-side law firms, uses Claude to run its heaviest workflows, according to Anthropic's case study on the company. Those workflows include analyzing a firm's operations and lawyer performance, dissecting case files that stretch to 70,000 pages, and drafting demand letters in each firm's house style. Each night the system also monitors thousands of cases across a firm and deploys agents based on what it finds.